**A teammate says waiting is free in Claude Managed Agents, and I think it's always billed as runtime. We use async tools. Who's right?**

Each of you has half of it, because the answer depends on what the agent is waiting for. Session runtime in Claude Managed Agents (beta) accrues while the session status is `running`.

- **Waiting on a script or on a call that the server runs:** time in `running` accrues runtime even if the agent does nothing but wait.
- **Waiting on your client**, such as for a custom tool result or a confirmation: no runtime accrues once nothing else runs and the session is idle.

The condition in the second case matters. With async tools, other work can keep the session `running` while a call waits on you, and that time counts.